The pre-commit security gate is a feature of the Opsera DevSecOps plugin, which is listed in the Claude plugin marketplace. It runs automatically before git commits and scans the staged changes. According to the plugin's listing, the gate blocks a commit when the scan finds issues of critical or high severity.